**Questions and answers: what `/seo-audit` finds missing or weak on a site**

These answers describe `/seo-audit`, the search engine optimization (SEO) skill in the Marketing plugin of Anthropic's anthropics/knowledge-work-plugins repository.

**When does a page count as stale?**
The content gap analysis flags a freshness problem when a page has not been updated in 12+ months, since such a page may be losing rankings.

**What is thin content?**
It is a page with insufficient depth to rank. The skill describes this as under 300 words for informational queries and lacking substance.

**How do competitors figure in the gap analysis?**
They appear in two ways. The skill looks for topics and keywords that competitors rank for and the user's site does not cover. It also looks for content types that competitors use and the user does not: guides, comparison pages, glossaries, tools and templates.

**What are funnel gaps and topic clusters?**
A funnel gap is content missing at a specific stage of the buyer journey, whether awareness, consideration or decision. A topic cluster is an opportunity to build a pillar page with supporting content.

**Does the skill check how existing pages connect to each other?**
Yes, in its on-page audit. Internal linking is evaluated on whether pages link to related content and whether anchor text, the visible wording of a link, is descriptive. Orphan pages are identified as well.

**What does it expect of images and URLs?**
All images should have descriptive alt attributes, with keywords included where relevant. URLs should be clean and readable and should include keywords, without excessive parameters or depth.